# Decision Guide: Delete a Bundle Domain or Detach the Bundle?

Claude Tag Bundles, managed through Anthropic's beta Organization API, have Bundle Domains, which allow or block requests in the sessions that can use the Bundle, and Bundle Targets, which represent attachments to Slack channels and Slack workspaces. Both can be removed with a `DELETE`, and the right one depends on what should go away.

**When one allow or block entry is no longer wanted, use Delete Bundle Domain.**

```
DELETE /v1/organizations/claude_tag/bundles/{bundle_id}/domains/{domain_id}
```

After the deletion, the requests that this entry allowed or blocked are decided by what else covers them. It helps to know what else applies to those requests before removing it.

**When the Bundle should come off a Slack channel or workspace, use Detach Bundle.**

```
DELETE /v1/organizations/claude_tag/bundles/{bundle_id}/targets/{target_id}
```

Repeating a detach returns 404, so a second call for the same `target_id` does not succeed.

**When the goal is to look at one attachment, use Get Bundle Target.**

```
GET /v1/organizations/claude_tag/bundles/{bundle_id}/targets/{target_id}
```

It returns a single Bundle Target. A 404 comes back once the Bundle Target has been detached, and it also comes back when `target_id` identifies another Bundle's Bundle Target. For that reason a 404 alone does not prove that a detach took place; the `bundle_id` and `target_id` may not belong together.

**When the full set of attachments is needed first, use List Bundle Targets.** A `GET` on `/v1/organizations/claude_tag/bundles/{bundle_id}/targets` shows the attached channels and workspaces, newest first by `created_at`, limited to those the organization owns. Attachments to anything else have no Bundle Target.